**Identifying the channel's agent behind a token**

Deleting and recreating a Slack channel is one event that changes the ID of its agent, which is Claude's identity in that channel. To see the full subject for a channel, copy it from the channel's **Advanced** tab. It consists of `wimse://identity.anthropic.com/org/<your organization ID>/agent/` followed by the agent's ID. An authorization server connected to Claude Tag finds this string in the identity token's `sub` claim, and the console calls its fixed first part the **Subject prefix**.